**My `oauth_exchange` settings point at `/etc/callback/client.pem`, copied from the sample. Is that path right for self-hosted Claude Managed Agents on Kubernetes?**

On Kubernetes, the paths need to change. Put the certificate files and any client secret in a Kubernetes Secret, and set the server chart's `server.extensionFiles.secretName` to that Secret's name. Then point `cert_file`, `key_file`, and `secret_file` at their paths under `/run/cma-server/extension-files/`.

For files named `client.pem` and `client.key`, the setting that authenticates the server to your assertion callback becomes:

```yaml
auth: { type: mtls, cert_file: /run/cma-server/extension-files/client.pem, key_file: /run/cma-server/extension-files/client.key }
```

This applies when the server uses the `oauth_exchange` supplier, which obtains short-lived tokens for a model gateway through your callback and your OAuth token endpoint.